Revenue range, EBITDA range, growth profile, geography and ownership type are the five deal parameters that shape a search for private equity targets in Anthropic's workflow. Ownership type can be founder-owned, PE-backed, or a corporate carve-out. Alongside these parameters, Claude is told to ask the user for a sector or industry focus. The instructions come from the discovery step of the deal-sourcing skill in the anthropics/financial-services repository.